# Glossary: terms from the start of AI Capabilities and Limitations

The terms below are given as Claude Academy uses them in its course AI Capabilities and Limitations.

**AI.** Within this course the word refers specifically to generative AI. The course marks off that meaning first, showing how generative AI differs from other forms of AI, and only then covers the four properties.

**AI Fluency Framework (4Ds).** This framework, also called the 4D Framework, describes human competencies.

**Human competencies.** These form the person's side of the system and are the subject of the 4Ds.

**Machine properties.** These form the AI's side of the system and are the subject of AI Capabilities and Limitations. They are what the human competencies respond to.

**One system.** Claude Academy uses this phrase for the framework and the course taken together, with human competencies on one side and machine properties on the other.

**Four core properties.** The course holds that generative AI has four of them: Next Token Prediction, knowledge, working memory, and steerability.

## Self-check

- *Is steerability a human competency or a machine property?* It is a machine property, one of the course's four core properties of generative AI.
- *Which three properties accompany working memory?* They are Next Token Prediction, knowledge and steerability.
- *Does the course attribute these properties to every kind of AI?* It attributes them to generative AI, the kind it means whenever it says "AI".